To guide the structure and content of the trial protocols it writes for devices and drugs, one skill in Anthropic's anthropics/life-sciences repository relies on reference templates written in markdown. It finds the available templates on its own and applies them dynamically, and the rule for what qualifies is simple: every file with the `.md` extension in the `assets/` directory. The skill that works this way is the clinical-trial-protocol-skill.